**How the security-guidance plugin combines rule files**

The security-guidance plugin for Claude Code, which reviews Claude's code changes for vulnerabilities, does not pick one rule file over another. It loads the file from each location where one exists (user, project and project local) and concatenates them. For `claude-security-guidance.md`, the plain-language guidance that its model-backed reviews read, the concatenated text has a combined cap of 8 KB. That limit covers all the scopes together.